**Linked billing: when ineligible organizations are turned away**

Linked billing (beta, part of Claude Platform OAuth) bills Claude API requests to a customer's Claude organization after that customer links it to your OAuth app. It rejects the two ineligible kinds of organization at different points. An organization that has only a Claude subscription can't link your app at all. An organization billed through a cloud marketplace (AWS, Google Cloud, or Azure) is refused either during the attempt to link or on every request that you bill to it, so a finished link isn't evidence that it can be billed.